Omar inherited Slack administration from a colleague who left. People mention that Claude can read PagerDuty, but he doesn't know which channels have that ability or how many keys were entered for it.

Each Claude Tag connector, the credential setup that lets Claude act in a tool from Slack, has its own page that answers both questions and is where changes are made. With the **Owner** role or the **Claude Tag Admin** permission, Omar goes to **Organization settings > Claude Tag**, selects the **Claude's connectors** tab under **Claude's access**, and selects the PagerDuty connector. **Claude's access** appears once the **Enable Claude Tag in Slack** switch is on.

On the page, **Assign access** lists where Claude can use the connector. The **Access from** table lists each credential that Claude holds for the service. Omar changes the connector's places and credentials from there.